**Sizing exercise: how big will the file frames be?**

A team operates the AI security server for Inference hooks in a Claude Enterprise organization that uses file checks (beta). The server rejects request bodies above 20 MiB. Which configurations work for file frames?

**Configuration A: content off.** Each frame arrives with `"content": {"type": "not_sent", "reason": "not_enabled"}` and is small. The server still has something to decide on, because `sensitivity_labels`, the report on Microsoft Purview labels, doesn't depend on whether `content` holds the file. With `not_sent`, the verdict comes from the rest of the frame under the team's own policy, and that policy can use labels alone.

**Configuration B: Send file content on, default limit.** Now `content.type` is `base64`, and `data` holds the whole file as the upload route received it, in padded base64 (RFC 4648 section 4). The frame is about a third larger than the file and is sent uncompressed. A 12 MiB file makes a frame of about 16 MiB, which fits. A file at the default 30 MiB limit makes one of about 40 MiB, which doesn't. Some frames may still show `not_sent`, with `not_supported` where the upload route doesn't send content, or `null` where neither reason fits.

**Configuration C: content on, smaller files.** An Owner lowers **Largest file size (MB)** so file frames stay under 20 MiB, which means files below roughly 15 MiB. This shrinks file frames only. Prompt frames are as large as before.

**Configuration D: raise the server's limit.** Frames of every kind top out at 64 MiB. A server that accepts bodies up to that size meets the requirement for turning on **Send file content** without lowering the file limit. The default limits of many servers are far lower, so check the value explicitly.